**What extra do I get from the Engineering plugin's `/standup` if I connect my tools?**

The `/standup` skill in Anthropic's `knowledge-work-plugins` repository calls this state "supercharged", and it names four kinds of tool, each contributing different material to the update. Source control supplies recent commits and pull requests. A project tracker supplies ticket status changes. Chat brings in relevant discussions and decisions, and CI/CD adds build and deploy status. All of this sits on top of the standalone mode, in which you describe your work yourself and Claude arranges it into yesterday, today and blockers.